# Questions and answers: is rerunning the Claude Code installer enough?

**My terminal closed during the install, and the script reported exit code 129. Can I simply try again?**
Yes. When the macOS/Linux install script prints `Installation was killed before it could finish` with code 129, 130, or 143, something interrupted it, and a closed terminal is one example. Run the install command again.

**The install failed with `Raw mode is not supported`. Will a second attempt behave differently?**
In most configurations it will. The script runs the latest release's `install` command even if an older version was requested, which gets past the error. Use `curl -fsSL https://claude.ai/install.sh | bash` on macOS or Linux, or `irm https://claude.ai/install.ps1 | iex` in Windows PowerShell. The exception is an organization whose startup configuration waits for the server-managed settings fetch, such as one that sets `forceRemoteSettingsRefresh`. There a piped install keeps failing.

**What about exit code 132, or 134 on a Mac?**
Each of these points to a specific error with its own fix. Code 132 corresponds to `Illegal instruction`, and code 134 on macOS corresponds to `dyld: cannot load`.

**The install hangs inside a Docker build. What should change before the next attempt?**
Set a working directory ahead of the installer:

```dockerfile
WORKDIR /tmp
RUN curl -fsSL https://claude.ai/install.sh | bash
```

**When should I report the failure?**
Report it for exit code 137 on macOS, 134 on Linux, or any code other than 129, 130, 132, 134, 137, and 143. Open an issue at https://github.com/anthropics/claude-code/issues that states the operating system and includes the complete installer output.